**A step-by-step feed that omits the model's reasoning**

A coding assistant built on Claude Opus 5.6 might list what the agent is doing between tool calls and have no place for reasoning. Setting `"display": "summarized"` in `thinking` doesn't fit, since it mixes reasoning summaries with the progress summaries. The Messages API has a beta option that returns only the progress summaries: add the `thinking-display-updates-2026-08-18` beta header and set `"display": "updates"`.